`batch_users` is the resource name in the granular OAuth scopes for Zoom Contact Center's batch user endpoints. According to `granular-scopes.md` in the Zoom plugin of Anthropic's knowledge-work-plugins repository, `contact_center:write:batch_users:admin` applies to both Batch create user profiles and Batch update user status. Batch update user profiles takes `contact_center:update:batch_users:admin`, and Batch delete user profiles takes `contact_center:delete:batch_users:admin`.